During testing of a recycling depot's tonnage-report chat, the supervisor saw shell commands scroll past only after they had executed. She now wants a chance to say no first. The developer's stopgap, a prompt line asking the agent to check in, gives her no button to press.

A working example exists in the assistant-ui quickstart for Claude Managed Agents (beta), found at `managed-agents/assistant-ui` in the `anthropics/claude-quickstarts` repository. It is a spreadsheet analyst in a chat built from assistant-ui primitives. Each bash command renders an inline Allow/Deny gate before it runs, so the user decides on the command inside the conversation.

The app is complete and runnable, with a managed session running the agent loop server-side and executing tools in a sandbox. The developer can run it, trigger a bash command to see the gate, and adapt the pattern to the depot's reports.